Dmitri's team runs one agent in Python and another in TypeScript. Both ask an internal rules service whether a shell command is acceptable, and he wants the command stopped whenever that lookup blows up.

In the Claude Agent SDK, he registers the lookup as a `PreToolUse` hook, a callback that runs before a tool call, with a `Bash` matcher and the block-on-failure option. Without the option, a crashed callback lets the call reach the normal permission flow. Here `check_policy` and `checkPolicy` stand for his own callbacks. The Python form requires Python Agent SDK v0.2.177 or later:

```python
options = ClaudeAgentOptions(
    hooks={
        "PreToolUse": [
            HookMatcher(matcher="Bash", hooks=[check_policy], on_failure="block")
        ]
    }
)
```

The TypeScript form spells the option `onFailure` and requires TypeScript Agent SDK v0.3.317 or later:

```typescript
import type { Options } from "@anthropic-ai/claude-agent-sdk";

const options: Options = {
  hooks: {
    PreToolUse: [{ matcher: "Bash", hooks: [checkPolicy], onFailure: "block" }]
  }
};
```